**My `system` is a plain string. Where would its cache marker even go?**

*Automatic caching already covers the dialogue, but I also want a fixed breakpoint after my instructions.*

Pass `system` as an array of text blocks, and give the block its own `cache_control`. Keep the top-level field so automatic caching continues to handle the conversation:

```json
{
  "model": "claude-opus-5-6",
  "max_tokens": 1024,
  "cache_control": { "type": "ephemeral" },
  "system": [
    {
      "type": "text",
      "text": "You are a helpful assistant.",
      "cache_control": { "type": "ephemeral" }
    }
  ],
  "messages": [{ "role": "user", "content": "What are the key terms?" }]
}
```

This Claude Messages API request uses two of the 4 breakpoint slots: one explicit breakpoint for the system prompt and one automatic breakpoint. Amazon Bedrock (`bedrock-runtime`) returns a 400 error for the top-level field, so use only explicit breakpoints on that platform.